**Request access**, **Generate token** and **Continue to Anthropic** are the buttons you click, in that order, to ask for zero data retention (ZDR) for end customers in the Amazon Bedrock console. The first sits on the **Zero Data Retention for Platforms** card under **Trusted access programs**. Copy the application token after generating it, because Anthropic's Verification Portal asks you to paste it. Switch to the AWS CLI if the program or **Request access** isn't shown, if **Opt in** is absent later on, or if you have many accounts.